**A teammate says advisors and `multiagent_20261001` behave the same wherever Claude Managed Agents runs, AWS included. True?**

No. Claude Managed Agents on Amazon Bedrock, which is in beta and operated by AWS, supports one multiagent type: `coordinator`. Neither `multiagent_20261001` nor advisors are available there, so a design that depends on either won't carry over from the Claude API.

One Bedrock detail matters when you build with `coordinator`: in a coordinator's session, the subagents run as the session's IAM role, not as the role set on their own agent. AWS's "Add tools and skills" page for Claude Managed Agents includes sample requests with the `coordinator` type.